**Responsibility matrix for tool calls in Claude Managed Agents**

A team that operates an agent on Claude Managed Agents needs to know which tool calls it has to execute itself. The answer depends on the tool type and, for some tools, on whether the environment is `cloud` or `self_hosted`.

| Tool | Who runs it |
|---|---|
| File and bash tools of `agent_toolset_20260401` in a `cloud` environment | Anthropic, on the session's container |
| File and bash tools of `agent_toolset_20260401` in a `self_hosted` environment | The developer's worker, which supplies and runs them |
| `web_search` and `web_fetch`, in both environment types | Anthropic's servers |
| MCP tools (`mcp_toolset`) | Anthropic's orchestration layer |
| Custom tools | The developer's application |

**The first three rows.** `agent_toolset_20260401` is the prebuilt toolset. With `cloud`, Anthropic executes everything in it, using the session's container for file and bash work and its servers for the web tools. With `self_hosted`, the file and bash tools become the team's job, because its own worker must provide them and execute them. The web tools stay where they were: `web_search` and `web_fetch` run on Anthropic's servers under either environment type.

**The MCP row.** An `mcp_toolset` gives the agent the capabilities that connected MCP servers expose. Access is granted one server at a time through the toolset, and Anthropic's orchestration layer runs the calls.

**The custom row.** The developer's application handles a custom tool call and returns the result.

Read together, the rows leave two kinds of work with the developer: custom tools, and the file and bash tools when the environment is `self_hosted`.